**Why did PwC's clients respond to deliverables made with Claude Code? I assumed the value was all in the code.**

PwC partner Ussama Baggili found that the non-coding output mattered more. He told Anthropic that once he started producing decks and HTML deliverables with Claude Code, clients gravitated toward them. Clients could click through them quickly, and in his words, "They were no longer shelfware." As a result, work that began as 100% coding shifted toward non-coding output, which Baggili judged to be more valuable for PwC's clients. This is his own account of his day-to-day practice as the leader of PwC's legacy and mainframe modernization work.